**Recognizing a requester entry by its label**

To confirm that a JSON object is one member's request for a directory connector, check its `type` field for the constant `"connector_request_requester"`. Every item in `data` from the Claude API call `GET /v1/organizations/connector_requests/{directory_connector_id}/requesters` (List Connector Request Requesters) has that label. It differs from the nested `type` inside the entry's `actor` object, which reads `"user_actor"`. This beta endpoint is for Claude Enterprise organizations that do not have HIPAA readiness enabled, and each call must send `anthropic-beta: ce-connectors-2026-09-16` or it returns `404`.